`match.claims` is a Map of String within a federation rule's match conditions in the `anthropic_federation_rules` data source of the Anthropic Terraform provider. It holds `{claim: value}` pairs that are compared exactly against top-level claims of the JWT (JSON Web Token). Only claims with string values can be matched this way. For non-string claims, the rule uses the `condition` field instead.